Volunteers at a public library help review what the catalog assistant has produced, and the developer wants them to look without changing anything. Listing every viewing permission one by one feels error-prone. On Claude Platform on AWS, IAM actions are named in the AWS `VerbNoun` style, as in `ListFiles` or `DeleteSkill`, and the verbs are assigned with enough discipline that the wildcards `aws-external-anthropic:Get*` and `aws-external-anthropic:List*` mark a clean read-only boundary. Allowing those two patterns gives the volunteers viewing rights. The developer should know what viewing includes, though: content can be downloaded. `GetFile` releases file bytes, `GetSkill` releases skill content, and `GetBatchInference` releases the results of a batch. Read-only means no writes, not metadata only.